**Where beta calls live in a Claude SDK**

To call the Claude API with experimental features switched on, SDK code goes through a dedicated namespace on the client object. Java and Rust developers reach it as `client.beta()`. C# and Go capitalize it as `client.Beta`, while PHP uses arrow syntax, `$client->beta`. The general form of this beta namespace, used for example in the Python SDK, is `client.beta`.